**Calling Archive Agent with curl**

Archive Agent, the beta endpoint for archiving a Claude Managed Agents agent on Amazon Bedrock, can be called with a single curl command. The command sends a POST with headers and AWS credentials, and it has no request body:

```bash
curl https://bedrock.$AWS_REGION.amazonaws.com/anthropic/v1/agents/$AGENT_ID/archive \
    -X POST \
    -H 'anthropic-version: 2026-10-21' \
    -H 'anthropic-beta: managed-agents-2026-04-01' \
    --aws-sigv4 "aws:amz:$AWS_REGION:bedrock" \
    --user "$AWS_ACCESS_KEY_ID:$AWS_SECRET_ACCESS_KEY" \
    -H "x-amz-security-token: $AWS_SESSION_TOKEN"
```

`$AGENT_ID` stands for the unique identifier of the agent to archive.